**Never seen a `workflow_run.*` event in my sessions. Is there a separate feed to subscribe to?**

They come on the session's own stream, under one condition. In Claude Managed Agents (beta), `workflow_run.*` events arrive in a session whose agent has dynamic workflows turned on. If your agent doesn't have that turned on, that would explain why you haven't seen any.

Once you do use dynamic workflows, keep interrupts in mind. Sending `user.interrupt` stops the agent while it runs, but it ends no workflow run. Code that treats an interrupt as the end of all activity would be wrong about the run, whose actual end is reported by `workflow_run.status_ended`.